A cloud security architect at a chemicals manufacturer manages the key that encrypts the company's content at Anthropic. When the R&D group asked for the Claude Science desktop app, she assumed that holding their own key would rule it out.

It doesn't. Organizations that use customer-managed encryption keys (CMEK) can turn on Claude Science, and the content Anthropic stores from the app is encrypted under their key. That includes:

- model-call logs of members' conversations with Claude
- skills that members publish
- session transcripts, for Enterprise organizations with the Compliance API enabled

The key doesn't extend to work that members send straight to their own SSH hosts, Modal account, or scientific model endpoints. Access to the standalone app ended on December 16, 2026 (January 8, 2027 for Enterprise), and Claude Science is now in Claude.